**Q: We run a bootstrap server for Claude Desktop and also push MDM profiles. Which one should carry `releaseChannel`?**

It depends on what your MDM (mobile device management) profiles contain.

- If the device has an MDM profile that sets only app-behavior keys, put `releaseChannel` in that profile. This holds even when the device also has a bootstrap server or the admin console.
- Otherwise, return `releaseChannel` from the bootstrap server. Don't rely on the profile that sets `bootstrapUrl`, because the server's response replaces the value in that profile.

Placement matters because `stable` is the default. If you set `staggered`, the slower channel, only where the device doesn't read it, the device updates to a newer release, and correcting the setting afterward doesn't move it back.